An eval, as described in Anthropic's July 22, 2026 article on Outtake's Recon Agent, is a structured, graded, automatable version of a manual reflection, meaning a person's review of how an agent run went. The precondition is that what good looks like has been codified into a repeatable check. Once that exists, an agent can be put in the judge's seat to read the 30-minute transcript and score the run. The Recon Agent is Outtake's long-running cyber investigator built on Claude.